Output that fails its evaluation in a Claude API workflow can be sent back for improvement. The grader, which judges the output against criteria, returns feedback to the producer that created it, and the producer submits an improved version. Rounds of producing and grading continue, ending when the grader accepts a submission. This feedback loop and iteration belong to the evaluator-optimizer pattern.